Kofi leads a network team whose alerts channel is read by many people. He wants urgent decisions to reach whoever is on call without pinging the whole room, and he wonders where the final report will land.

With the claude-tag-oncall plugin for @Claude Tag, the answer depends on the kind of Slack channel. In a dedicated incident channel, which is short-lived and opened per incident, the `🏁 [Investigation complete]` close is also sent to the channel's top level. Kofi's is a monitoring channel, a team's standing channel where alerts land. There the close stays in the alert's thread. So does anything that needs a person: an escalation or decision goes in that thread with the current oncall @-mentioned there. It is never posted top-level and never broadcast.